A marketing coordinator has one set of campaign results stored in Box. Her director wants a slide, the analyst wants a spreadsheet, and the regional team wants a short write-up, and she would rather not assemble the material three times.

The Box Agent, Box's AI agent, covers this case, according to Anthropic's Box case study. With Claude, the agent generates multiple document formats from a single conversation, so the same source material can come back as a slide, a spreadsheet or a written brief. She asks for the slide first and then requests the other formats in the same conversation. The agent creates PowerPoint, Excel, Word and PDF files through Anthropic's Skills API and its pre-built skills for those formats, and Box did not need a separate code-execution environment to offer this.